**Q: Our company is on Claude Enterprise and finance wants to know who our biggest spenders are. Is there an API for that?**

Yes. The Get Per-User Cost endpoint, `GET /v1/organizations/analytics/user_cost_report`, returns cost in USD for each user over a date range and ranks users by spend, so the accounts responsible for the most cost appear first by default.

```
GET /v1/organizations/analytics/user_cost_report?starting_at=2026-03-01T00:00:00Z&ending_at=2026-04-01T00:00:00Z
```

Two conditions apply. Your organization must be on a Claude Enterprise plan, and the API key you call with must have the `read:analytics` scope. The endpoint is also marked legacy, so if you are building something new, use `GET /v1/organizations/analytics/cost` in the Usage and Cost Analytics API.